Inbox-manager, a skill in Anthropic's Small Business plugin, tells Claude to hand over the whole email thread, not a summary, when it passes an item to another skill. The receiving skill needs the attachment, the sender's address, the full history, and the timestamps. The reason given concerns vendor bills: a summary loses the invoice PDF, which is the only part the `ap-processor` skill actually needs.